The Deployments API in Claude Managed Agents (beta), which creates and manages scheduled deployments, checks the agent's models for async tool support at two moments. The first is when you turn async tools on by setting `async_tools` to `{"type": "enabled"}`. The second is when you change the deployment's agent while async tools are already on. In both cases, a model that lacks support for async tools causes the request to fail with a 400 error.